**Change record: enabling Claude Opus 5.6 for a project that calls `global` and `us`**

*Platform:* Claude Models on Google Cloud (Google managed), part of Google Cloud's Agent Platform.

*Change:* Turn on data sharing for `claude-opus-5-6` in both locations that the project uses.

*Effect to approve first:* Once data sharing is on, Anthropic has access to the prompts sent to Claude Opus 5.6 and to the model's responses. A team that needs zero data retention should not make this change. It leaves data sharing off and contacts its Google Cloud or Anthropic account team.

*Blocker check:* VPC Service Controls blocks data sharing by default. When it protects the project, a support case filed with Google Cloud is the way to get data sharing allowed.

*Execution:*

1. Open Model Garden and consent to the Advanced AI Safety Addendum for the project.
2. Go to the Claude Opus 5.6 model card, click **Enable**, answer the questions, and accept the terms. A customer with a private offer takes a different route: accept the offer in Cloud Marketplace, then enable the model's location with the `enableModel` API.
3. Send a `setPublisherModelConfig` request for `claude-opus-5-6` in `global`.
4. Send a second `setPublisherModelConfig` request for `claude-opus-5-6` in `us`. Each location in use needs its own request.

Both requests carry the same two values:

| Field | Value |
| --- | --- |
| `publisherModelConfig.dataSharingEnabledProvider` | `ANTHROPIC` |
| `updateMask` | `dataSharingEnabledProvider` |

*Risk:* Leaving out `updateMask` makes the request replace the model's other settings, logging among them.